**Q: I've got one ad that looks like a dud and another that looks like a star. How long does the ad-manager skill in Anthropic's Small Business plugin want me to wait before acting on either?**

A: Its diagnostics reference sets a separate minimum for each decision. Pausing a campaign needs 30 days or 50 results, whichever comes first. Declaring a creative (one version of an ad) the winner needs 1,000 impressions and 15 results per variant, so every variant has to clear both numbers. And if you think your cost per result is trending up or down, the reference counts that trend as real only after 3 consecutive weeks in the same direction. The reasoning it gives is that small accounts produce noisy numbers.